**Checking my design: I'm building on the Zoom Meeting SDK and need to be in two meetings simultaneously. I figure I need a second SDK instance, maybe isolated from the first. Right?**

That matches the guidance in the Zoom plugin for Claude, the partner-built plugin in the GitHub repository anthropics/knowledge-work-plugins. Its meeting-sdk reference on multiple meetings says that "two meetings at once" typically requires two separate Meeting SDK instances. It adds that these often need separate process contexts, separate browser contexts or separate devices as well, so a second instance may not be sufficient without that isolation. The underlying constraint it gives is that, in most SDK/client integrations, a single client instance is designed around one active meeting session at a time.